A web app using the Zoom Meeting SDK fetches a signature from a backend before it joins a meeting, and a sample of such a signature-generating backend lives on GitHub at `zoom/meetingsdk-auth-endpoint-sample`, according to the partner-built Zoom plugin's `zoom-meeting-sdk-web` skill. Anyone looking for the SDK's own code together with `helper.html` is directed by that skill to the repository `zoom/meetingsdk-web`.